**I'm pretty new to this. So far I've been clicking around the Claude Console to manage our organization, and a teammate sends raw requests for the rest. Is it true that we can do this from the Python SDK instead? Where would I even look?**

Yes, that's true. Anthropic's Python SDK includes the Admin API, the API for managing your organization, as a beta announced on Aug 26, 2026. You'll find it here:

```
client.beta.organization
```

Anthropic gives that same location for the TypeScript, C#, Go, Java, PHP, and Ruby SDKs. If you prefer a terminal, the ant CLI offers the Admin API too. Either route replaces writing raw requests or working by hand in the Claude Console for the areas it covers.